**Q: How widely does DoorDash use Claude, and is it all through Claude Code?**

Use is "pretty much widespread across the org," DoorDash co-founder and CTO Andy Fang said in an Office Hours interview with Claude Code creator Boris Cherny, and it takes two forms. People either use the coding agent Claude Code or use Claude models within other harnesses, meaning other tools built around the models.

Fang also said DoorDash was investing a lot more in automation, with the aim of making the increased throughput as frictionless as possible. Two of the investments he named were CI/CD, the continuous integration and delivery processes that code passes through before shipping, and AI code review agents that DoorDash built using Claude.